**How to let mods write user settings under `sec-default`**

Claude Code's built-in `sec-default` mod holds back a person's mods from writing their user settings file. An administrator lifts that hold with one option.

1. Add the option in managed settings, under the plugin's `pluginConfigs` entry:

```json
{
  "pluginConfigs": {
    "cc-plugin-sec-default@builtin": {
      "options": { "allowModsToWriteUserSettings": true }
    }
  }
}
```

2. Write the value as the literal `true`. Anything else leaves the option off, the same rule that applies to `allowModsToOverrideDenyRules`.

3. Know what becomes writable. Every mod the person has, model-written mods in dev-mods among them, may use `$.fs.write` or its own Write or Edit on `settings.json` or `cowork_settings.json` in the config folder as first read (or the file it links to), and on `keybindings.json` beside it. Nothing changes for project or local files, for a process, command or script naming a settings file, or for a write while the model's call on one is not allowed.

4. Account for the effect. Mods can now change `autoMode`, `permissions`, `hooks` and `env` and strip the person's own deny rules, even on a host that sets `CLAUDE_CODE_RESTRICT_PERSONAL_CONFIG`. Managed values still win; consider `allowManagedPermissionRulesOnly`, `allowManagedHooksOnly` and `forceHotReloadPrompt` alongside.

5. Note the known limits. The hold is best effort and does not cover a direct write of a managed file either. If the user file is a link to a project, local or managed file, that target is opened. The folder itself moves when `HOME` is set before the first read, whether by a settings `env` or by a mod acting ahead of a reload of `sec-default`.